**How can I see what Claude searched for with tool search, and is it always five results?**

Look at the `input` of the `server_tool_use` block, which records Claude's call to the tool search tool in a Claude API response. The field depends on the variant: `pattern` for regex (`tool_search_tool_regex_20251119`) and `query` for BM25 (`tool_search_tool_bm25_20251119`).

Five is only the default cap. The input may also contain an optional `limit`, an integer between 1 and 10,000, that sets the most matching tools the search will return. Claude sets it as part of its search. A regex search capped at ten results has this `input`:

```json
{"pattern": "weather", "limit": 10}
```

With no `limit` present, at most 5 tools come back.